An engineer maintaining a code-review bot finds an unfamiliar model ID, `claude-mythos-5-1`, in a colleague's branch. Her company takes part in Project Glasswing, and she wants to know what the ID refers to, who it is for, and what terms come with it before she merges the change.

The ID belongs to Claude Mythos 5.1, which launched on September 1, 2026 for Project Glasswing participants. Her company's participation is what makes the model an option for the bot.

Data retention is the term to note. Claude Mythos 5.1 requires 30-day data retention, and it can't be used under zero data retention without express authorization from Anthropic. Claude Fable 5.1 (`claude-fable-5-1`) launched the same day with the same retention requirement, as the successor to Claude Fable 5.